Nobody on a cinema chain's guest services team can say why the current sorter sends gift card questions to the projection technicians. It returns a label and nothing else, so supervisors double-check its work and the developer has no clue what to fix.

Many traditional machine learning models give little insight into how they decide. Claude, used through the Claude API for ticket routing, can give a short explanation of each classification. The developer asks in the classification prompt for a brief reason along with the category, then shows that reason to agents beside the ticket.

The explanations serve two purposes. They help the team trust the automation, since a supervisor can read why a ticket went where it did. They also help the team adjust it when needed: if the reasons show that "screen" is understood differently than the chain intends, the category definitions can be revised.